`include_granted_scopes` is a parameter of the Zoom OAuth authorize URL that makes a request include previously granted scopes. The zoom-oauth skill in the partner-built Zoom plugin (anthropics/knowledge-work-plugins) shows it without a value, followed by a `scope` parameter that holds the additional scopes being requested:

```
https://zoom.us/oauth/authorize?...&include_granted_scopes&scope={additional_scopes}
```

The `...` stands for the other parameters of the authorize request.